A warehouse assistant built on Claude Managed Agents calls the company's own stock-lookup function. In the observability platform, the developer sees agent turns and model requests, but nothing for the lookup and nothing for the outgoing calls from his application.

He has set up only the API side of OpenTelemetry tracing. The missing spans, which are the individual steps of a trace, come from the Anthropic SDK running inside the application. The SDK emits the `anthropic.custom_tool_use` span for a custom tool that the application runs, and it emits the client span for each request to the session.

These spans appear only once SDK tracing is set up. SDK tracing and API tracing can be used separately or together. With both in place, a request's SDK and API spans land in one trace, so the stock lookup appears alongside the turns around it.